**`script` field of the `Workflow` tool (TypeScript Agent SDK v0.3.149 and later)**

`script` holds an inline workflow script, a program that orchestrates subagents in the background. It must begin with `export const meta = { name, description }` written as a literal. The body follows and uses `agent()`, `parallel()`, `pipeline()` and `phase()`. An optional `phases` array in `meta` groups agents under named stages in the progress view. The tool's own `title` and `description` input fields are ignored, since `meta` sets both.

```typescript
export const meta = { name: "repo-audit", description: "Audit each package" }
// body: agent(), parallel(), pipeline(), phase()
```